**`OpenTelemetry` versus `OpenTelemetryRequest` in the Anthropic C# SDK: same thing?**

*The names are close enough that I keep mixing up which setting goes where.*

They are two separate entry points. `OpenTelemetry` is a property that you set when creating an `AnthropicClient`, and it handles the content mode or turns spans off. `OpenTelemetryRequest` is an option applied through `client.WithOptions(...)`, and it carries a conversation ID.

```csharp
// OpenTelemetry property: record content.
AnthropicClient client = new()
{
    OpenTelemetry = new() { Traces = new() { ContentMode = OpenTelemetryContentMode.Content } },
};

// OpenTelemetry property: spans off for this client.
AnthropicClient quietClient = new() { OpenTelemetry = false };

// OpenTelemetryRequest option: conversation ID.
var conversation = client.WithOptions(options => options with
{
    OpenTelemetryRequest = new() { ConversationId = "conv_42" },
});
```

Calls that belong to the conversation then go through `conversation`, for example `await conversation.Messages.Create(parameters)`.